A developer at a consulting firm calls a routine that sets up a Zoom account and a kickoff meeting. She needs to know how to tell whether it worked, and what happens to the account if only the meeting fails.

The Zoom plugin's `provisionUserWithMeeting` example reports through its return value. On success it returns `success: true`, a `user` object (`id`, `email`, `name`) and a `meeting` object (`id`, `topic`, `join_url`, `start_url`, `start_time`). On failure it logs the message and returns `success: false` with the error message:

```javascript
// Cleanup: If user was created but meeting failed, optionally delete user
// await deleteUser(user.id, accessToken);

return {
  success: false,
  error: error.message
};
```

The cleanup line is commented out, so by default a user created before a meeting failure remains. Deleting it is noted as optional and left to her.